`limit` and `page` control pagination on the Claude Admin API list endpoints for Workload Identity Federation (WIF) service accounts, federation issuers and federation rules. `limit` is the page size, from 1 to 100, and defaults to 20. `page` is a cursor: send the previous response's `next_page` value as this query parameter. A rules list response looks like this:

```json
{
  "data": [{ "id": "fdrl_...", "name": "gha-deploy", "...": "..." }],
  "next_page": "..."
}
```